Curious how Anthropic's own team builds its coding tool, a startup engineer wants to try a workflow they use. Anthropic offers the feature-dev plugin for this, describing it as a multi-agent workflow that it uses to develop Claude Code and suggesting it as a way to see plugins in action. A plugin is an installable bundle of Claude Code customizations, and this one comes from a marketplace, a curated collection of plugins. He runs two commands in Claude Code, in this order:

```
/plugin marketplace add anthropics/claude-code
/plugin install feature-dev
```

The first line adds the `anthropics/claude-code` marketplace, and the second installs feature-dev.